**Zoom Video SDK Unity Wrapper: position in the event flow**

The Zoom Video SDK Unity Wrapper is the component that the Session Manager Script calls in the Unity architecture documented by the Zoom Plugin for Claude. The wrapper emits SDK event callbacks. Those callbacks flow back to the Session Manager, the script at the center of the design, and the Session Manager then updates the Unity scene and UI.